**Compliance API for Claude: questions about availability, keys, and tooling**

**Who can use the Compliance API?**
The Compliance API, the record that carries Claude conversation content, is generally available for Claude Platform customers and for Claude chat on Enterprise plans. Public Sector organizations are excluded from the Enterprise chat availability.

**Which role turns it on?**
The Primary Owner enables it.

**Our company has a parent organization with several child organizations. How far does one access key reach?**
Scope is set when a key is created. A key created by a Primary Owner can span every organization under the parent. An Owner's key reaches that Owner's organization only.

**Must a Primary Owner's key always be parent-wide?**
No. A Primary Owner can also create a key scoped to one child organization, since scope is a per-key choice at creation and is not fixed by the role.

**Does it work with the security and legal tools we already have?**
It can be integrated with the CASB (cloud access security broker), DLP (data loss prevention), eDiscovery, and SIEM (security information and event management) tools an organization runs. Many of those vendors have already built integrations on the Compliance API.

**Is a full data export in Claude Enterprise just another name for the Compliance API?**
The two are distinct. A full data export is a separate Primary Owner capability for pulling the organization's data wholesale, as opposed to reviewing it case by case.